A platform engineer wrote "never run the database reset command" in capital letters at the top of her project's Claude Code instructions. A colleague asks whether that sentence actually blocks anything, and she realizes she doesn't know.

It doesn't block anything. In Claude Code, `CLAUDE.md` and the topic files in `.claude/rules/` are guidance: Claude reads them, but Claude Code doesn't enforce them. Enforced behavior comes from `settings.json`, whose settings Claude Code applies directly, whether Claude follows them or not. Two mechanisms there matter. Permissions control which commands and tools Claude can use. Hooks run your own scripts at specific points in a session.

She can leave the sentence in `CLAUDE.md` as context, but the real restriction on the reset command belongs in permissions or a hook in the project's `.claude/settings.json`.